An engineer at a virtual events company has a dashboard that goes stale whenever rooms or assignments change during a meeting. He wants the app to be told when something changes.

The Zoom Windows Meeting SDK reports breakout room data changes through `IBODataEvent`. The app implements that interface and registers the listener on its `IBOData` object, the Data role that reads breakout room information. There are three callbacks. `onBOInfoUpdated(const zchar_t* strBOID)` covers one room's info, `OnBOListInfoUpdated()` covers the room list, and `onUnAssignedUserUpdated()` covers the list of unassigned users. The room list callback begins with a capital O, unlike the other two.

```cpp
class BODataEventListener : public IBODataEvent {
public:
    void onBOInfoUpdated(const zchar_t* strBOID) override {
        std::cout << "[BO] Room info updated: " << strBOID << std::endl;
    }
    void OnBOListInfoUpdated() override {
        std::cout << "[BO] Room list updated" << std::endl;
    }
    void onUnAssignedUserUpdated() override {
        std::cout << "[BO] Unassigned user list updated" << std::endl;
    }
};

data->SetEvent(new BODataEventListener());
```